**When a classifier shifts or stops loading**

A custom classifier in Claude Approvals can start costing a different amount, or giving different answers, although no pull request touched it. That is possible when its definition names a model family like `sonnet`, because the model behind the family name can change. A classifier that pins one exact model ID faces a different outcome: once that model is retired, the classifier no longer loads. Both behaviors follow from the value of `model` in `def.yml`. Team and Enterprise organizations can use Claude Approvals in public beta.